**Q: Last I heard, Claude in Chrome was a pilot where you had to click approve on every single step. Is that still how it works?**

No, both parts changed on August 26, 2026. On that date Anthropic announced that Claude in Chrome, which lets Claude work inside your browser, was generally available on every paid Claude plan. The same announcement said Claude could now take actions autonomously in the browser instead of needing approval for each one. In place of a manual approval at every step, a safety classifier validates each action before it is performed, checking that the action is safe and that it matches what you asked for.